**Quick check: in the Zoom plugin's Windows transcription guide, Japanese is `jp` and German is `ge`, right?**

Neither is correct. The live transcription guide for the Zoom Video SDK on Windows, part of the partner-built Zoom plugin in anthropics/knowledge-work-plugins, uses `ja` for Japanese and `de` for German. Its table of common language codes has six entries:

| Code | Language |
|---|---|
| `en` | English |
| `es` | Spanish |
| `fr` | French |
| `de` | German |
| `zh` | Chinese |
| `ja` | Japanese |

These are the common codes that the guide lists. To see what is available at runtime, its example loops over `GetAvailableLanguages()` on its `TranscriptionManager` wrapper class and prints each language's `getLTTLanguageID()`.